Kenji is migrating a report generator and has found that its date-rounding behavior, which clearly exists in the old code, was never tested. He is unsure how a comparison harness can cover it, or what should happen to the tests he does have.

The rewrite step in the Claude Code Migration Kit's 00b judge-setup prompt addresses both. Claude converts the portable tests, those expressible as external calls that both implementations answer, into assertions that run against old and new code through the external interface. Both versions get the same inputs and the same expected outputs, and the results are diffed mechanically.

For a behavior the old code clearly has but no test covers, Claude writes a real-world scenario instead. The prompt says a small harness of a handful of real-world scenarios, diffed against the original, is enough. Kenji's rounding behavior would be handled that way.